After her agent picks a shipping option on a florist's checkout page, a developer wants `claude-opus-5-6` to learn that the total changed. Her current trick is to stash the note and prepend it to the next page read.

The browser toolset in the Claude Python and TypeScript SDKs (beta) offers a direct route. In a driver subclassing `BetaAbstractBrowserToolset20260801`, action members such as `left_click` may return nothing or a single line of text. Claude gets a brief confirmation like `Clicked.`, then that line in a separate text block. This covers every member apart from the screenshot, navigation, tab and string members.

The string members work differently: `read_page`, `get_page_text`, `find`, `read_console`, `read_network` and `javascript_exec` each return a string, and Claude reads exactly that string. An empty string shows up as `(empty)`. She can return her note from the click and leave page reads untouched.